Priya runs a two-person bakery and uses Claude to draft supplier emails. A friend mentions being asked a long series of questions by Claude about how she uses AI, and Priya wonders whether a person at Anthropic was secretly typing those questions. The tool that fits this description is Anthropic Interviewer, a research survey tool from Anthropic. It is powered by Claude, and it conducts detailed user research interviews automatically and at scale. The interviewing is done by the tool itself, which is how Anthropic can hold in-depth research conversations with large numbers of users. Priya's friend was most likely taking part in this kind of automated research interview. Anthropic Interviewer runs on the Claude Free, Pro and Max plans.